**Streaming with threshold compaction in Python: where's the summary text, and what do I save afterward?**

On the Claude Messages API (beta `compact-2026-01-12`, edit `compact_20260112`), the two delta types use different fields. A `compaction_delta` carries the summary in `delta.content`, and a `text_delta` carries reply text in `delta.text`. Guard the first with `or ''` in case it is empty. Inside the `with client.beta.messages.stream(...) as stream:` block:

```python
for event in stream:
    if event.type == "content_block_delta":
        delta = event.delta
        match delta.type:
            case "compaction_delta":
                print(f"Compaction complete: {len(delta.content or '')} chars")
            case "text_delta":
                print(delta.text, end="", flush=True)

message = stream.get_final_message()
messages.append({"role": "assistant", "content": message.content})
```

`get_final_message()` returns the accumulated message, and its `content` is what you append as the assistant turn.